A developer updates Claude Desktop and finds that plugins from a marketplace she added herself months ago no longer load, and the marketplace has vanished from view.

Her organization has `userPluginMarketplacesEnabled` set to `false`. Earlier releases only blocked adding marketplaces. Claude Desktop v2.16120.0 (2026-09-29) widened the effect: marketplaces that the organization did not provision were hidden in every tab, and installs and updates from them were refused. Sessions that the app starts load plugins only from the organization's marketplaces, the organization plugins directory, the app's own uploads and the user's own skills folder. On devices where the key was already `false`, plugins from previously added marketplaces therefore stop loading once the app updates.

Nothing is deleted. If her administrator removes the key or sets it to `true`, the marketplaces and their plugins are restored.